**Halving the cost of high-volume Claude requests**

A developer with a large number of Claude requests to run can cut their cost by 50% by submitting them as batches that are processed asynchronously. The feature built for this job is the Message Batches API. For a worked example, the Claude Cookbook published a recipe in October 2024 titled "Batch processing with Message Batches API".